To find where the Meeting SDK Android skill in the Zoom plugin for Claude begins, look at `SKILL.md`, which serves as the skill's entrypoint. The preflight checklist in the plugin's `skills/meeting-sdk/android` folder has a different status: it is recommended as an operational convention, and the skill does not require it. That checklist, the Meeting SDK Android 5-Minute Preflight Runbook, states this distinction about itself.